**Isn't the presence of a `tool_use` block enough reason to execute it?**

*My loop runs any tool call it finds in Claude's streamed response. I've done it that way for ages.*

With `eager_input_streaming: true`, that habit can run a half-finished call. Any stop reason other than `tool_use` can cut a `tool_use` block off partway through its input. The leftover fragment usually still parses as a valid partial object, so parsing alone won't flag it. The stop reason is what catches the truncation:

```python
message = stream.get_final_message()
if message.stop_reason == "tool_use":
    ...  # validate input, then run tools
```

For every other value, such as `max_tokens`, `refusal` or `pause_turn`, no tool should run, even when the response contains a block that looks usable.